**Q: New to Claude Security. What are my options for hooking it up to the rest of our tooling, and how do I choose?**

There are three, and each serves a different need. The Claude Security API pulls findings (reported vulnerabilities) into ticketing, vulnerability management, and reporting tools and lets you resolve them from there; it requires a personal access token from Claude Security settings. The Claude Security connector suits engineers who want to pull up a finding in Claude or Claude Code, fix it, and resolve it in one session. Webhooks, also created in Claude Security settings, push new-finding events to your systems in real time, for example into Slack or Jira. Choose the API for tracking, the connector for hands-on fixing, and webhooks for alerts. Claude Security is a beta feature for Claude Enterprise accounts.